The `--daily` flag of the digest skill, part of the Enterprise Search plugin in Anthropic's GitHub repository anthropics/knowledge-work-plugins, sets the digest's time window to the last 24 hours. It is also the default: the skill tells Claude to use `--daily` whenever the user supplies no time-window flag. The skill's argument hint lists the available choices:

```
[--daily | --weekly | --since <date>]
```

`--weekly` covers the last 7 days, and `--since` takes a custom start such as `--since Monday`.